**A dated ID that does not signal deprecation**

Treating every `@` date suffix as a sign of deprecation gives one wrong answer on Claude Models on Google Cloud (Google managed). Four of the five dated IDs do belong to deprecated models (Claude Opus 4.5, 4.1 and 4, and Claude Sonnet 4). The fifth, `claude-haiku-4-5@20251001`, is Claude Haiku 4.5, which isn't marked deprecated. The only other listed Haiku model, Claude Haiku 5.5, is called on Agent Platform with the undated ID `claude-haiku-5-5`.